**Fewer firewall wildcards when allowing Claude Desktop**

An administrator who wants as few wildcard rules as possible can allow eleven Anthropic hosts by exact name for Claude Desktop:

```text
anthropic.com
api.anthropic.com
s-cdn.anthropic.com
assets-proxy.anthropic.com
claude.ai
a.claude.ai
assets.claude.ai
downloads.claude.ai
claude.com
platform.claude.com
sso.claude.com
```

Wildcards can't be removed completely. Some subdomains are created dynamically, so these four patterns must stay:

```text
*.livepreview.claude.ai
*.livepreview.claude.app
*.claudeusercontent.com
*.claudemcpcontent.com
```

Together the two blocks form the narrower Anthropic host allowlist for the desktop app. It replaces the broad wildcard list but not the hosts for browser checks (`hcaptcha.com`, `*.hcaptcha.com`, `challenges.cloudflare.com`).